**The advisor entry in a `multiagent` roster**

An advisor entry sits alongside the three specialists in the coordinator's `multiagent` config in the Claude Cookbook multiagent recipe for Claude Managed Agents (beta). It has this form:

```
{"type": "advisor", "model": ...}
```

The entry is not an agent: it names a model that the coordinator can consult mid-turn, has no tools, and cannot be spawned or messaged. The coordinator consults the advisor before writing the sales proposal, using it to check the case-study picks and the pricing framing against the prospect's priorities.